# Design note: what admins can see and what is stored for Claude artifacts

This note maps the oversight tools for artifacts on Claude Team and Enterprise plans, along with their gaps.

**Compliance API.** Artifacts made in conversations and in the Artifacts tab are recorded at the artifact level. Two types need a closer look. A doc produces events for the doc itself, while edits, comments, and other activity inside it aren't recorded yet. A Claude Data artifact (one started from the Data template, such as a dashboard) is recorded when it is created, viewed, edited, or deleted, and the record omits its content.

**Inventory of shared Data artifacts.** Organization settings > Artifacts has a Published artifacts list. Filtering Type to Data shows every shared Claude Data artifact with its owner and visibility.

**Analytics.** Claude Design usage analytics count only claude.ai/design, the standalone app. A design made in a conversation or in the Artifacts tab doesn't appear, so these numbers don't describe all design work in the organization.

**Audit logs.** Standalone Claude Design doesn't support them.

**Stored uploads.** People creating designs and docs may upload design assets, brand guidelines, screenshots, and other materials. Those uploads are stored persistently, under the same data retention and deletion policies as other Anthropic products for organizations. Claude Design doesn't currently support data residency requirements.

In practice, use the Compliance API to learn about artifact-level events, use the Published artifacts filter to learn who owns a shared Data artifact and how visible it is, and read the analytics as a picture of the standalone app alone.